**Inherited a federation profile with no `identity_token` in it, yet it authenticates fine. Where is the JWT coming from?**

From the environment. In a Workload Identity Federation profile, `authentication.identity_token` is optional, so a block like this is valid:

```json
"authentication": {
  "type": "oidc_federation",
  "federation_rule_id": "fdrl_...",
  "service_account_id": "svac_..."
}
```

With the block absent, the Claude SDK falls back to one of two variables for the JWT that your identity provider issues. `ANTHROPIC_IDENTITY_TOKEN_FILE` holds a filesystem path to the token, and the SDK rereads that file on every exchange. `ANTHROPIC_IDENTITY_TOKEN` holds the literal JWT as a string. Check the workload's environment for either name to see which route your setup uses.